**Questions to ask before self-hosting Claude Managed Agents sandboxes**

**Where can I use it, and is it generally available?**
Self-hosted sandboxes are a beta feature, with the beta header `managed-agents-2026-04-01`. The three platforms are the Claude API, Claude Platform on AWS, and Claude Models on Google Cloud (Anthropic managed), all in beta.

**Is anything different on Google Cloud?**
Yes. The worker, the process that serves sessions in your sandbox, is something you write yourself there. Your code calls the Environments Work endpoints.

**What does Anthropic still secure?**
It secures what it runs, in any environment: session and work queue integrity, multitenant isolation, and agent-context minimization.

**What becomes my job?**
Under the shared responsibility model, you take on the sandbox image and runtime hardening, egress controls, storage and rotation of the service key, isolation of untrusted workloads, per-session credentials, the permissions tools run with, log retention, and the local copies of memory stores.

**Does Managed Agents qualify for zero data retention?**
In general it is not eligible for zero data retention (ZDR). The one exception covers self-hosted Managed Agents under Legacy ZDR. Sessions hold state, and their transcripts remain until you delete them.

**Can Anthropic manage the content that reaches my worker?**
It cannot. Tool outputs and conversation content travel through your worker and remain in your environment, and Anthropic has no visibility into how the worker treats them after delivery. Deciding what to keep, redact, or delete is up to you, in line with your own policies.